A language-learning app is adding a second cloud provider, and its developer has started a config file with one empty slot per platform, expecting each to name Claude Opus 4.6 differently.

Most of those slots hold the same string. The model ID `claude-opus-4-6` identifies Claude Opus 4.6 on the Claude API, Microsoft Foundry, Claude Platform on AWS, and Claude Models on Google Cloud, in both its Google managed and Anthropic managed forms. Amazon Bedrock (bedrock-runtime) is the one exception, with its own Bedrock-style ID.

The config can therefore shrink to a default and a single override, shown here in Python with the app's own platform label:

```python
def opus_4_6_id(platform: str) -> str:
    if platform == "bedrock-runtime":
        return "global.anthropic.claude-opus-4-6-v1"
    return "claude-opus-4-6"
```

Claude Opus 4.6 is a legacy model, so migrating to Claude Opus 5.6 is worth considering too.